**Explaining a drop in traffic to an Inference hooks server**

Your AI security server, which returns allow or deny verdicts for a Claude Enterprise organization's Inference hooks, received far fewer requests yesterday than usual. Either calls failed on the way, or fewer requests were in scope. The two explanations leave evidence in different places, with different lifetimes.

**Failed calls: the settings page.** **Recent errors** helps only soon after the event. It holds the 10 most recent failures and clears an hour after the last one, so yesterday's entries may well be gone. A surviving entry tells you when the failure occurred, its error type, and whether the category is `webhook_error` (your endpoint or the connection to it) or `relay_error` (inside Anthropic's systems). It never includes request content or your endpoint URL. An empty list proves little for a second reason: if Anthropic can't read the counters, the best-effort panel shows no errors and zero failures.

**Narrower scope: the Activity Feed.** Look for `rbac_role_permission_added` and `rbac_role_permission_removed`, which record edits to the list of excluded roles. Such edits require identity management permission, which narrows down who could have made them. Changes to **Inspect** and to the inspected roles appear in the feed as well.

If the feed shows a switch to **Only selected roles**, expect these reductions:

- Requests without a member behind them stop being inspected. Requests made with API keys and Claude Tag conversations in Slack are examples.
- Broad custom roles aren't included automatically. A role whose **Capability access** is **All capabilities** or **All generally available** must be selected like any other.
- Inspection falls to nothing when no member set to **Custom roles** is assigned a selected role.